**I assumed custom tools in Claude Managed Agents use `tool_use` and `tool_result` blocks like the Messages API. Do they?**

They don't; Managed Agents works with events. You declare a custom tool on the agent itself, with `type` set to `"custom"`. Each call to that tool reaches your application as an `agent.custom_tool_use` event. For a call that's allowed, you respond by sending a `user.custom_tool_result` event.

The pattern you're thinking of belongs to the Messages API, where tools go in each request's `tools` parameter, calls come back as `tool_use` blocks, and results are sent as `tool_result` blocks in the following request. Custom tools in Managed Agents are available for all models on the Claude API, Amazon Bedrock, Claude Platform on AWS, and Claude Models on Google Cloud (Anthropic managed).